How does a garden centre keep track of which care guide belongs to which plant when it sends many prompts together? Its developer considered pasting the plant's label into the prompt and asking Claude to repeat it back.

The Message Batches API has a dedicated field for this. In the Anthropic Rust SDK, one batch entry is a `BatchCreateRequest`, which pairs a `custom_id` chosen by the caller with that request's `BatchCreateRequestParams`. The `custom_id` comes back on the result line, so the label can stay out of the prompt.

```rust
let params = BatchCreateRequestParams::builder()
    .model("claude-opus-5-6")
    .messages([MessageParam::user("Write a care guide for lavender")])
    .max_tokens(16000)
    .build();
let entry = BatchCreateRequest::builder()
    .custom_id("request-1")
    .params(params)
    .build();
```

The developer repeats this for each plant with a different id, such as "request-2", and passes all the entries to `create`.